Multi-step work suffers when Claude skips its reasoning, while a short, routine request finishes sooner and uses fewer tokens. A developer weighing those two effects should also know that many Claude models refuse the option entirely, which makes reducing effort the better opening move. The option being weighed is the Messages API feature called turning off thinking.